**Listing failed tool calls from result blocks alone**

Which tool ran, what it returned, and whether it failed can all be read from one block in an Inference hooks transcript (Claude Enterprise only), with no search for the original call:

```python
failed = [
    (block.get("tool_name"), block["content"])
    for message in frame["messages"]
    for block in message["content"]
    if block["type"] == "tool_result" and block["is_error"]
]
```

That block is `tool_result`. Failure is flagged by `is_error`, the newline-joined output text is `content`, and the repeated name, possibly `null`, is `tool_name`.